A contractor has been hired to put a florist chain's order-taking assistant under an encryption key that the chain holds itself. She asks what has to be arranged before her start date. The feature is a customer-managed key (CMEK), attached to a workspace in the Claude Console, and two things must be in place. First is the role: whoever attaches the key needs to be an Organization Admin, so either she gets that role or an existing admin does the step. Second is access: the organization must have customer-managed keys available, through Enterprise Frontier Safeguards (EFS, in beta) or Enterprise Data Controls. The role differs on one platform. If the chain runs on Claude Models on Google Cloud (Anthropic managed), the person setting up the key needs `roles/claude.admin` instead of Organization Admin.